Kenji, a developer, keeps a release checklist that he made in Claude Cowork in early August 2026. It needs two more steps, and since he can't change it directly, he has started rebuilding it from scratch by copying items over by hand.

Republishing saves him that work. The checklist is a live artifact, one made in Cowork before August 19, 2026, and live artifacts can't be edited in place. To make changes, he turns it into a new artifact:

1. Open the live artifact and click "Share."
2. Choose to republish it as a new artifact.

From there he can edit it like any other artifact and add his two steps. If he has the new Claude experience that combines chat and Cowork, the steps may look somewhat different.